Running several self-hosted sessions on a single host with memory attached calls for one container per session, according to the self-hosted sandboxes README in Anthropic's claude-quickstarts repository. Without virtualization, two sessions sharing a machine would see the same location on disk, so each would read the other's memories and overwrite them. The cause is the fixed filesystem path at which a Claude Managed Agents memory store mounts in the sandbox.